**Planning in VS Code without hitting a flat refusal**

While planning a database migration in VS Code, Marta used to see Claude Code refuse a command outright because no automatic check could assess it. Her workaround was to leave the plan, run the command herself and paste the output back.

She can now decide in place. Claude Code 2.1.332 (November 25, 2026) changed plan mode in the desktop app's Code tab and in VS Code to ask for approval, instead of refusing, when no auto mode safety check can judge a command. An auto mode safety check is the automatic test of whether a command may run.

The change holds for plans entered from the Manual or Accept edits modes. Marta switches into plan mode from one of those two, and when such a command comes up she gets an approval request to accept or decline.